The Code of Conduct of anthropics/k12-teacher-skills, Anthropic's GitHub repository holding the agent skills included with Claude for Teachers, opens with a commitment. The project pledges to provide "a welcoming and respectful environment for everyone who participates in this project." That pledge holds regardless of age, body size, disability, ethnicity, gender identity and expression, level of experience, nationality, personal appearance, race, religion, or sexual identity and orientation.